Priya leads product at a scheduling-software company, and her CEO keeps asking the same three questions: where do we beat our rivals, where could they hurt us, and what have they launched lately? Her answer so far is a pile of browser tabs and a half-finished spreadsheet.

Claude Cowork fits this job, and Claude Academy describes the workflow in a use case for product teams called "Competitive teardown and positioning gaps." Priya points Claude at a folder containing her product overview and positioning documents, names the competitors, and asks it to browse their product, docs, changelog, pricing page and recent reviews. Claude produces two things: a feature and positioning matrix that compares the products, and a gap brief showing where her company wins, where it is exposed, and what the competitors shipped. Both are written back to her folder.